The owner of a small event-planning business watches customers get lost in her long booking form. She asks her developer what a shared-browsing tool could do for them during a call.

He answers from the `zoom-cobrowse-sdk` skill in the partner-built Zoom plugin (anthropics/knowledge-work-plugins), which covers these Zoom Cobrowse SDK features:

- Annotation tools offer drawing, highlighting and a vanishing pen.
- Privacy masking hides sensitive fields from agents using CSS selectors.
- Remote assist lets the agent scroll the customer's page.
- Multi-tab persistence keeps the session going across browser tabs.
- Auto-reconnection recovers the session after a page refresh.
- BYOP (Bring Your Own PIN) provides custom PINs with npm integration.

Each feature has an example file, such as `examples/annotations.md` or `examples/remote-assist.md`. He notes the stated limits: masking does not support `<img>` elements or links, and reconnection needs third-party cookies.